**Extra files that join the knowledge-wiki corpus**

Beyond the fetched filings, the corpus gains two synthetic files during the notebook's normalize step, and it also gains a real board deck provided that the deck was downloaded. The deck is 6 slides, roughly 1 MB, and comes from running `python3 fetch_real_deck.py`. A Word note is included in `example_data/` and can be regenerated with `python3 make_analyst_docx.py`. Neither script is required, and both follow `fetch_data_room.py` in the setup order of the knowledge-wiki quickstart from anthropics/claude-quickstarts.